**"High Memory Usage with Large Codebases" in Claude Code**

"High Memory Usage with Large Codebases" is the entry in Anthropic's `claude-code-monitoring-guide` troubleshooting guide for Claude Code consuming excessive resources. It recommends three measures: using the `/compact` command regularly to reduce context size, closing and restarting Claude Code between major tasks, and adding build directories to `.gitignore`. The directories it shows are these:

```gitignore
node_modules/
dist/
build/
.next/
```